**Recent changes, attempted fixes and the closing request**

The content-rich debugging prompt example in Anthropic's guide "Scaling agentic coding across your organization" tells Claude Code that the sample problem started after running `npm update`. It lists fixes already tried, including restarting the PostgreSQL service, verifying database credentials with `psql`, reinstalling `node_modules` and rolling back to a previous git commit. The prompt closes with this request: "Please help identify the root cause and provide a fix that addresses both the database connection issue and any potential problems in the authentication flow."